The pre-ship checklist closes the skill template in Anthropic's single agent loop kit (`skill/templates/skill-template.md` in anthropics/single-agent-loop-kit). It is written as an HTML comment with four items: a named owner, the covering eval's path, a score comparison, and the skill's origin. "The fold" is the kit's step of turning a subagent into a skill and tools in the main agent.

```markdown
<!--
Before this ships:
- Owner (a named person):
- Eval that covers it (path):
- With and without test: score with the skill ___, without ___. If they match, delete the skill.
- Came from subagent / prompt (path at the commit before the fold):
-->
```